# Code review: a report built on Claude API OpenTelemetry spans

This Python draft reads attributes from exported spans. The application calls both the Claude API's token counting endpoint and its OpenAI-compatible endpoint, `POST /v1/chat/completions`.

```python
USAGE_ATTRIBUTES = [
    "gen_ai.usage.input_tokens",
    "anthropic.message.count_tokens.input_tokens",
]

def summarize_chat_span(attrs):  # anthropic.chat.completions.create
    return {
        "stop": attrs["anthropic.message.stop_reason"],
        "first_chunk": attrs["gen_ai.response.time_to_first_chunk"],
        "thinking_sent": attrs.get("anthropic.thinking.type"),
    }
```

**Remove the second usage attribute.** `anthropic.message.count_tokens.input_tokens` is the `int` token count in the response to `POST /v1/messages/count_tokens`. That count isn't usage and doesn't belong in a sum of token usage. Both the Anthropic SDK and the Claude API emit an `anthropic.messages.count_tokens` span for such a request, with the API span as the childless child of the SDK span. Only the SDK span has the count and `gen_ai.request.model`.

**The `stop` lookup fails.** An `anthropic.chat.completions.create` span has `gen_ai.response.finish_reasons`, a `string[]` such as `["stop"]`, instead of `anthropic.message.stop_reason` and `anthropic.message.stop_details.category`. To match a span to a response, add `anthropic.request.id`, which holds the `x-request-id` header's value.

**Make `first_chunk` optional.** The attribute exists only when the response streams. On this span it measures the seconds until the first chunk with content or a tool use.

**Rename `thinking_sent`.** The endpoint translates each request into a Messages API request, and this attribute holds the Messages API value. It is `adaptive` when the endpoint converts `enabled` to adaptive thinking, so it doesn't always show what the application sent.

```python
USAGE_ATTRIBUTES = ["gen_ai.usage.input_tokens"]

def summarize_chat_span(attrs):
    return {
        "finish": attrs.get("gen_ai.response.finish_reasons"),
        "request_id": attrs.get("anthropic.request.id"),
        "first_chunk": attrs.get("gen_ai.response.time_to_first_chunk"),
        "thinking_type": attrs.get("anthropic.thinking.type"),
    }
```